`IZoomSDKAudioRawDataDelegate` is the Zoom Meeting SDK delegate type that receives raw audio in Step 4, "Subscribe to Raw Audio/Video", of the Zoom plugin's Meeting SDK Bot (Linux) guide. The bot reaches the audio helper through the meeting service's audio controller and passes the delegate to `subscribe`. The second argument, `true`, selects mixed audio:

```cpp
IZoomSDKAudioRawDataDelegate* audioDelegate = new MyAudioDelegate();
SDKError audioErr = meetingService->GetMeetingAudioController()
    ->GetMeetingAudioHelper()
    ->subscribe(audioDelegate, true);  // true = mixed audio
```